Four product managers report to Elena, and their weekly metric explanations arrive in four different shapes, with different definitions and different breakdowns. She has tried circulating a template, and it keeps getting ignored.

Sharing a customized skill in Claude Cowork addresses this. `/metrics-review` ships in the Product Management plugin as a starting point for analyzing product metrics. Once Elena has edited it with her feedback, it carries three things of hers: her metric definitions, her segment order (for example plan, then platform, then signup source), and her narrative format. She shares that customized skill with her teammates. Any PM can then answer "why did this move" in her structure, and the weekly readout stays consistent no matter whose number it is.